**Modeling an invoice with several purchased items**

*New to this! Each of my invoices has one customer and one total, but a bunch of rows like "2 widgets at $150.00 each". How would I describe that so Claude fills it in from Python?*

Nest one Pydantic `BaseModel` class inside another. Structured outputs, the Claude API feature that makes Claude's response follow your schema, accept this kind of definition in the Anthropic Python SDK. One class describes a single row, and the invoice class holds a list of rows:

```python
from pydantic import BaseModel


class LineItem(BaseModel):
    description: str
    quantity: float
    unit_price: float


class Invoice(BaseModel):
    invoice_number: str
    date: str
    total_amount: float
    line_items: list[LineItem]
    customer_name: str
```

Pass the outer class to `client.messages.parse()` as `output_format=Invoice`. `LineItem` comes along through the `line_items` field.